**Q: I'm new to the Claude API. My ticket only says "use Opus", no version. What do I put as the model?**

Put `claude-opus-5-6`. When Opus is named without a version number, the default is Claude Opus 5.6, and a request that spells out "Opus 5.6" leads to the same ID. Don't shorten it to `claude-opus-5`, which is the ID of a different, earlier model, Claude Opus 5. Model IDs have to be exact, since an incorrect one produces an API error. You can look the model up in Python through the Models API, which returns live model details:

```python
m = client.models.retrieve("claude-opus-5-6")
m.id
m.display_name
```